A crossword publisher doesn't want Claude reading a site of solved puzzles while drafting clues. The host is refused for the whole organization, yet Claude opens a page there and quotes it.

Claude Tag domain entries, the allow and block rules in a Bundle, apply only to requests that pass through Agent Proxy. In an Anthropic-hosted environment, several kinds of traffic answer to the environment's network access setting instead:

* Pages that Claude opens with its fetch tool
* Plain HTTP requests
* Some package installs

The block entry is therefore only part of the job. To keep the fetch tool and plain HTTP requests off that host, the publisher must also use an environment that doesn't allow the host, and should check the environment of each channel. The Claude Tag API is in beta and is offered only to Claude Enterprise organizations.